A student building a study app spends whole afternoons in one Claude Code session on Haiku 5.5. The conversation keeps growing, and he would like it trimmed well before it gets huge, partly because Haiku 5.5 requests cost more per token once the prompt passes 100K tokens.

Left alone, Claude Code compacts a Haiku 5.5 session near 400K tokens, and in some cases later than that. The point at which compaction happens is controlled by the auto-compact window, which is how full the context window may get before Claude Code compacts the conversation.

To make it happen earlier, he gives the model a smaller window. With Haiku 5.5 as the current model, he runs:

```text
/autocompact 200k
```

Claude Code applies that size to the running session and saves it for Haiku 5.5 in his user settings, so later sessions on that model use it too.